What an industry covers, how large it is now, how fast it has grown, and which trends and drivers move it are the topics of 2-3 paragraphs in an equity research initiation report. A chart accompanies them, showing market growth from the historical period through the projected period. In Anthropic's anthropics/financial-services GitHub repository, the initiating-coverage skill of the equity-research plugin gathers these items in its report template under the heading Industry Definition & Market Size.